Charting blood pressure or heart rate, charting lab values, going back over what took place at a recent visit, and getting a lab result explained are all things a user can ask Claude to do with their own athenahealth record. These requests depend on linking that record to Claude, which is the job of the athenaPatient MCP connector. The Claude marketplace lists it as athenahealth (beta).